**Default workspace shows up as null in my cost report. Is that still how it works?**

*A colleague told me that traffic in the default workspace can't be attributed to an ID in Claude Platform reports, so I filter on null. Correct?*

That describes the legacy Usage and Cost API, whose reports show `null` as the `workspace_id` for the default workspace. For tracking usage and costs by workspace, use the Usage and Cost Analytics API instead. It reports the default workspace's usage and costs under that workspace's own ID, which has the `wrkspc_` prefix like any other workspace ID. Filter on that ID rather than on null. The same ID appears in the `anthropic-workspace-id` response header of Claude API requests that resolve to the default workspace.